Wen is building a booking app for a climbing gym. Every time she opens Claude Code, it looks through the folders again, works out which packages the app depends on, and checks what has already been built. Yesterday it guessed wrong about how her project was organized, and she spent a while pulling it back on course.

This is how Claude Code behaves when a project has no CLAUDE.md file. It starts fresh each session, so it must re-explore the codebase, figure out the needed dependencies and learn which features already exist. It sometimes fills gaps with assumptions, and those make it harder to steer. The fix is a CLAUDE.md file: a Markdown file in the project root that Claude Code reads automatically at every session start, giving it persistent memory about the project.